**What does the Effort setting actually do?**

*First week using Claude Desktop at work (we're on the third-party, or 3P, setup). There's an Effort option next to the models and I have no idea whether to turn it up.*

The effort level decides how much thinking Claude puts into each response, and you choose it with the **Effort** control in the model picker. Turning it up gets you more thorough answers, at two costs: responses take longer, and they use more tokens. A lower level makes sense when speed and token use matter more to you than depth.